**Error isolation in `ListenersManager.checkEvent()`**

`ListenersManager.checkEvent()` is the method that runs listener handlers for an event in the Claude Agent SDK email-agent demo (TypeScript). Each handler call sits inside try-catch. When a handler throws, the method logs the listener's ID with the error and carries on, so the other listeners still run and the email sync as a whole does not fail.

```typescript
try {
  console.log(`Executing listener: ${id}`);
  const context = this.createContext(listener.config);
  await listener.handler(data, context);
} catch (error) {
  console.error(`Listener ${id} failed:`, error);
  // Continue with other listeners, don't fail entire sync
}
```